# Runbook: renewing an MCP tunnel server certificate on Helm

Use this runbook for a Claude Enterprise MCP tunnel installed with Helm, where you issue the server certificate from your own certificate authority (CA). Run it ahead of the expiry date, or whenever the certificate needs another hostname.

**Conventions.** Helm commands use `values.yaml` and the name `mcp-tunnel`. If the install has another install name, put that name wherever `mcp-tunnel` appears. Installs managed with Argo CD or `kubectl apply` (Kustomize included) follow these Helm instructions wherever their tool has none of its own.

**Issue and check.** Create a new `tls.crt` and `tls.key` from your CA that meet the server certificate requirements. Check the certificate, and proceed only if it passes.

**Update the Secret.** The certificate lives in the `tunnel-tls` Secret, which `serverCertSecret` names. From the directory with the new files, run this for each install:

```bash
kubectl -n mcp-tunnel create secret generic tunnel-tls \
  --from-file=tls.crt --from-file=tls.key --dry-run=client -o yaml |
  kubectl -n mcp-tunnel patch secret tunnel-tls --patch-file /dev/stdin
```

**Confirm the load.** The proxy loads the new certificate without being restarted. Read the `mcp-proxy` log on each install and look for `TLS certificate reloaded`, which appears within 2 minutes of writing the files. One exception applies: if the pods are in `Init`, delete them so that they restart, and skip the log check.

**If the line never appears:**

- `reload cert failed`, with no reload following it, means the old certificate is still being served. Correct the files.
- A log with no failure means the proxy never saw the files. Verify that you wrote them to this particular install.